**Q: I keep seeing reports like "works in MCP Inspector or Claude Code CLI but not claude.ai," where claude.ai ends in an authorization error. What's typically behind that?**

A redirect from the MCP URL to a different host explains that common report. The two kinds of client react differently to it. Local clients such as MCP Inspector and the Claude Code CLI fail fast when they hit a redirect, so the misconfiguration is visible right away. claude.ai follows the redirect, drops the `Authorization` header because the host changed, and the trouble only shows up later as "Authorization with the MCP server failed." To see whether a connector URL has this problem, inspect its status and `Location` header:

```bash
curl -sI https://your-server.example.com/your-mcp-path
```